**After an outage fallback, our conversations return to Claude Fable 5.1. The fallback turn also shortened an old message and looked clean. What should I expect on the way back?**

Expect an ordinary prefix break. On the fallback turn, the older model could not read the preserved `thinking` blocks, so the Claude API reported only `model_binding_mismatch` and never checked them against the edited history. Claude Fable 5.1 can read the blocks, so it runs the prefix check and finds the edit.

The result depends on `prefix_mismatch_behavior`: a 400 in `"error"` mode, or `prefix_binding_mismatch` in `"drop_block"` mode. The failure appears later than the turn that caused it, so scan and measure every turn of a mixed-model conversation, not only the turn where the model changed.